**A check before the first call to a system**

Before Claude calls a system that it reads directly during a portfolio review, it is told to find out whether the plugin holds a provider file for that system. The check is a listing of `${CLAUDE_PLUGIN_ROOT}/providers/`. A folder bearing the system's name means all of its files get read and then followed throughout the read of that system, not just on the opening call. The step is part of portfolio-rebalance-review, a skill in the Claude for Financial Advisors plugin from Anthropic.